**Hi! My first self-hosted session finished fine, but when I looked in `/mnt/memory/` afterwards the folder was gone. Did I lose everything my agent learned?**

A vanished folder is the expected result. When a self-hosted Claude Managed Agents session ends normally, the SDK worker `EnvironmentWorker` (Python, TypeScript or Go) does three things in order. It runs a final memory sync, gives pending uploads up to 30 s to flush, and then deletes the memory store directories.

The memories live in the store on Anthropic's side, where the Console lets you view them, and the local folder was only a working copy. That sequence describes a normal ending: a worker cancelled mid-session skips the final sync but still uploads changed files, and a killed worker does no teardown.